**Is the terminal the only way to look at sessions on my self-hosted Claude Managed Agents Compose stack?**

No. You can also open a session in the console on your own server. Once you begin the console setup, `docker compose` commands run with this setting, which names two Compose files:

```text
COMPOSE_FILE=docker-compose.yml:docker-compose.oidc.yml
```

It applies from the console setup onward. If your shell doesn't keep variables between commands, put it in front of each `docker compose` command, for example:

```bash
COMPOSE_FILE=docker-compose.yml:docker-compose.oidc.yml docker compose logs -f cma-server
```

An agent that runs the setup on a person's behalf should do the console part only if the person asks for it.